**I keep seeing both `output_format` and `output_config.format` in Claude code samples. Is one a typo?**

Neither is a typo, because the names belong to different layers. `output_format` is the argument of `client.messages.parse()` in Claude's Python SDK, and it takes a Pydantic model. `output_config.format` is the field that the Claude API receives for JSON outputs, the feature that makes the response follow your schema. The Python SDK bridges the two. Given `output_format=ContactInfo`, where `ContactInfo` is your Pydantic class, it transforms the model's schema, sends the result as `output_config.format`, validates the response, and places the parsed model in `parsed_output`. Write `output_format` when passing a Pydantic model to `parse()`, and write `output_config.format` when building the request body yourself.